# Briefing: Following Customer Data Through a SaaS Agreement

**Subject:** how the saas-msa-review skill, in the commercial-legal plugin of Anthropic's claude-for-legal repository, traces where a customer's data goes.

**To other companies.** The skill regards subprocessors as a data protection matter with a SaaS twist: the list changes during the subscription. Claude is to note whether the current list is published, available on request or unavailable; whether changes come with an advance notice period; and whether objection rights are blocking, notice-and-terminate, notice-only or absent. The same list, together with the data flow, is where a vendor's sending of customer data to a third-party LLM (OpenAI, Anthropic, Google) would show up.

**Into the vendor's models.** A vendor may say it trains only on "anonymized" or "aggregated" data. The skill calls "anonymized" without a definition weak and asks whether the standard meets GDPR Recital 26, HIPAA Safe Harbor or another named standard, and whether it is reversible. If the vendor serves the customer's competitors, training could leak competitive intelligence into outputs they see, so the skill looks for a competitive isolation commitment.

**Into AI outputs.** Where the product drafts, summarizes or analyzes, the questions are who owns the outputs and whether the vendor can reuse them as training examples. The vendor's AI use may also expose the customer itself; the skill cites EU AI Act deployer obligations, FTC §5 undisclosed data-sharing exposure (*FTC v. Humor Rainbow/OkCupid*) and state AI laws.

**Back out at exit.** The portability check covers export format, export availability, days of post-termination access, export cost (free, time and materials, per-GB or per-record) and deletion certification. Vendor retention of "anonymized" or "aggregated" derivatives is material: it is checked against the team's stance and flagged either way.